Workflow states in the Canopy build plan, a specification in Anthropic's archived riv2025-long-horizon-coding-agent-demo repository, come in two layers. There are three status categories: To Do, for work that has not started; In Progress, for work actively being done; and Done, for complete work. There are also four default statuses: To Do, In Progress, In Review and Done. To Do, In Progress and Done each belong to the category of the same name, while In Review falls under In Progress.